When a streamed Claude API response contains some text and also a tool call, the client needs to see where each piece begins, grows and ends. The stream reports this per block. The beginning of a text or tool_use block is announced by `content_block_start`. Every new token or chunk of incremental content arrives in a `content_block_delta`. The end of the block is reported by `content_block_stop`. In the Python SDK, these names are the values of `event.type`.